**Q: My hunch from practice is that an infringer with its own registrations is more likely to hit back. Does the ip-legal cease-desist skill see it the same way?**

It does. According to the `/ip-legal:cease-desist` skill in Anthropic's claude-for-legal repository, a counterparty with its own IP portfolio is more likely to understand the posture, to counter-assert, and to file a declaratory-judgment (DJ) action. The diligence question is whether it holds registered marks, patents or copyrights in adjacent classes. To answer it, the skill calls for a quick USPTO TESS / TSDR search on the accused entity and also on its affiliates. The result goes on the memo's IP portfolio line, or "none found" if nothing turns up.